Noor, a freelance web developer, found a useful server in the Anthropic Directory and connected it from her terminal with `claude mcp add`. Because it was listed in the Directory, she assumed that Anthropic had checked the instruction packs it sends to Claude Code.

That assumption is wrong for her setup. Anthropic's security scan of MCP skills, the skills a Model Context Protocol server provides, covers two groups: third-party Directory connectors added on claude.ai, and custom connectors in Enterprise organizations that keep security scanning on. Even there, some organizations load connector skills unscanned. Skills from other connectors or servers aren't scanned, and that includes Directory servers added with `claude mcp add`.

Skills can direct Claude to run code, and a server can change its skills at any time. Noor keeps the server only if she trusts it.